Imagine opening a Claude Managed Agents (beta) event stream with previews requested and getting back a 400 instead of events. Read the error for the name of the preview parameter. If it appears there, the request should be checked for an unsupported event type, because only two can be previewed: `agent.message` and `agent.thinking`. A valid session-level request, with the brackets percent-encoded, looks like this:

```
GET /v1/sessions/{session_id}/events/stream?event_deltas%5B%5D=agent.message
```

The parameter in question is `event_deltas[]`, repeated once per event type.